# Questions and answers: which Claude apps gateway requests carry `headers:`?

In `gateway.yaml`, an upstream is a model provider that the Claude apps gateway forwards requests to, and `headers:` sets fixed headers for one upstream. The option needs Claude Code v2.1.277 or later on all gateway replicas. This upstream reaches Google Cloud's Agent Platform through a proxy named in `base_url`:

```yaml
upstreams:
  - provider: vertex
    region: us-east5
    project_id: example-prod
    base_url: https://upstream-proxy.internal.example.com/v1
    auth: {}
    headers:
      x-source: claude-apps-gateway
      x-proxy-token: ${PROXY_TOKEN}
```

**Does my proxy see `x-source` on streaming requests?**
Yes. `/v1/messages` carries the headers on every provider, streaming or not.

**What about token counting?**
`/v1/messages/count_tokens` carries them on any provider other than `bedrock`, so the `vertex` upstream above sends them.

**Why is Amazon Bedrock different?**
The gateway uses Bedrock's `CountTokens` call for `/v1/messages/count_tokens` and for requests that the client abandoned, and that call goes out without `headers:`. A proxy in front of Bedrock has to let `/model/{id}/count-tokens` through without them.

**Is any other request sent without them?**
The Workload Identity Federation token exchange doesn't carry them either.

**If a request fails over to this upstream from another one, whose headers does it have?**
Only this upstream's. The `headers:` of the earlier upstream don't travel with the request.

**Does the provider receive `x-proxy-token`?**
It does, along with `x-source`, unless the proxy removes the headers before forwarding the request.